A digital health company built its patient intake tool on the Claude API and signed a health data agreement with Anthropic in mid-2025. The CTO now wants care coordinators to use an Enterprise plan with the same patient information, and he assumes that the existing paperwork carries over.

The signing date decides this. A Business Associate Agreement (BAA) signed for Claude API usage before December 2, 2025 covers only API usage. It doesn't extend to the HIPAA-ready Claude Enterprise plan. Because this company signed earlier than that date, it must sign a new BAA with its Anthropic account team to add Enterprise plan access.

An organization that signed later is in a different position: BAAs signed after December 2, 2025 can cover both Claude API usage and the Enterprise plan under a single agreement.